**Already running my own sandbox worker. Any way to use my private MCP server without setting up a tunnel?**

Yes. With a Claude Managed Agents (beta) self-hosted sandbox, you can wrap the MCP server as custom tools and have your worker serve them. The worker is the process on your infrastructure that claims sessions, runs each tool call locally, and posts the result back.

An MCP tunnel governs how Anthropic reaches MCP servers in your network, and wrapping the server as worker-served custom tools lets you skip it. Tool inputs and outputs still flow to Managed Agents on Anthropic's side, so the model can receive results and decide on its next step.